**Q: My last Claude Ultra invoice has my old address on it. I'm sure support can just regenerate it with the right one. Who do I ask?**

Regenerating it isn't possible. Once an invoice for a web-purchased Claude Pro, Max, or Ultra plan has been issued, Anthropic can't edit, correct, or reissue it. The name and address printed on it came from your payment method at the time of issue, which is why the old address appears. What you can do is update your billing details in Settings > Billing (claude.ai/settings/billing). The new details apply to future invoices only, and you'll see them on your next invoice.